# Worked example: predicting when a Bash `if` filter fires in Claude Code

A Claude Code hook handler can set `if` to a permission rule so that it runs only for certain tool calls. Suppose three handlers sit on `PreToolUse`, one of the six events where `if` is evaluated (the others are `PostToolUse`, `PostToolUseFailure`, `PermissionRequest`, `PermissionDenied` and `PreSkillShellCommand`; elsewhere a hook with `if` never runs). Their patterns are `Bash(git *)`, `Bash(rm *)` and `Bash(git push *)`.

**Claude runs `FOO=bar git push`.** Leading `VAR=value` assignments are removed first, which leaves `git push`. The `Bash(git *)` handler runs.

**Claude runs `npm test && git push`.** Every subcommand is tested against the pattern. The second one matches, so the `Bash(git *)` handler runs here too.

**Claude runs `echo $(rm -rf /)`.** Commands nested in `$()` or backticks are inspected as well. The inner `rm -rf /` matches, and the `Bash(rm *)` handler runs.

**Claude runs `echo $(date)`.** Nothing in it matches `rm *`, so that handler stays idle. The `Bash(git push *)` handler does run, although the command contains no git call. A pattern that specifies more than the command name runs its hook anyway when the input contains `$()`, backticks or `$VAR`.

**Claude runs input that Claude Code can't split into subcommands.** The pattern isn't applied, and the hook runs.

These last two cases show that the filter is best-effort. An allow or deny that has to be enforced belongs in Claude Code's permission system rather than in a hook.